Since there was room, the developer of a campus advising bot loaded ten years of course catalogs into every request. The bot now misses prerequisites that it reported correctly when it saw only the current year's catalog.

The symptom matches context rot: as the token count in a Claude model's context window grows, accuracy and recall degrade. A larger window lets the model handle longer and more complex prompts, and most Claude models offer 1M tokens on the Claude API, but more context is not automatically better. What goes into the window matters as much as how much space it has.

The fix is curation. The developer can send the catalog year and department that apply to the student's question and leave the other nine years out. The token counting API gives an estimate of the trimmed request before it is sent.